A freelancer's bookkeeping helper on Claude Sonnet 5.5 shortens long chats in its own backend, and its developer wants a method that cannot get old reasoning rejected.

Claude Sonnet 5.5 has preserved thinking: the Claude API checks replayed `thinking` blocks against the conversation before them. The recommended client-side shape is simple compaction. Summarize the conversation into one plain user message, then start the next request with that summary and the new user turn:

```json
[
  {"role": "user", "content": "Summary so far: March invoices are reconciled; two receipts are missing."},
  {"role": "user", "content": "Now start on April."}
]
```

No earlier turns and no earlier thinking are replayed, so nothing remains to fail the check. Summarizing only the last N turns and dropping the rest also counts, provided nothing older than the summary goes out verbatim. Server-side compaction or context editing is preferred where it fits.